Pine Labs One, the connector between Claude and a merchant's authenticated Pine Labs account, supports actions as well as viewing. Merchants can raise support tickets through it. They can also manage three things, according to its Claude marketplace listing: PineAI agents, chat sessions and scheduled business reports.